**Keeping displayed tool names in step with a deployed server**

Suppose a developer renames one tool and drops another on an MCP server that is published in the Claude directory. Deploying to the server is what changes the tools. The names that people read on the directory listing need their own update, because they are stored among the listing details. The mechanism for refreshing them is a listing edit, which goes to a reviewer for approval.